**Prefix check: which thinking a change invalidates**

Under the prefix check, run by Claude models with preserved thinking such as Claude Opus 5.5, invalidation is limited to thinking that already sits after the changed content.

| Action | Existing thinking |
| --- | --- |
| Add an update at the end | All valid |
| Change turn 2's message | Turn 1 valid; turn 2 onward invalid |
| Change `system` or `tools` | All invalid |

In each of the three cases, the thinking that Claude produces after the action is valid.